Claude Code produced higher fidelity outputs than alternatives for presentations and internal tools, Pendo found, according to its Chief AI Officer Zain Lakhani. He said that Pendo employees are building web pages and dashboards that get deployed and shared inside the company. Lakhani stressed that this work lasts: "These aren't one-off analyses. They stick around." The comparison with alternatives is Pendo's own finding, reported in Anthropic's customer Q&A with the company.